**Q: I use Claude Code on Windows with the PowerShell tool. I heard PowerShell commands can be auto-approved the same way Bash ones are. Did I hear right?**

A: You did. Claude Code 2.1.119 allowed commands run through the PowerShell tool to be auto-approved in permission mode, which matches how Bash commands behave. The change brought the two shell tools into line on this point: auto-approval in permission mode was already Bash behavior, and 2.1.119 extended it to PowerShell tool commands. You need that release or a later one to get it.